**Q: I just joined a team and barely know our repo yet. If I use the Feature Dev plugin, how does it figure out how the existing code fits together?**

That job belongs to code-explorer, one of three specialized agents that the Feature Dev plugin in the Claude marketplace deploys. The code-explorer agent traces execution paths through the code and maps the architecture layers, with the goal of understanding the patterns that already exist in the codebase. Codebase exploration is the second of the plugin's seven phases, following discovery and preceding clarifying questions, architecture design and implementation. The other two agents, code-architect and code-reviewer, handle proposing implementation approaches and reviewing quality.